# Troubleshooting Artifact downloads in the Compliance API

These entries cover the Claude Compliance API's Download Code Artifact Content endpoint, `GET /v1/compliance/apps/code/artifacts/{artifact_id}/content`.

**A Claude Doc returns `422` with `multi_file_unavailable`.**
The request probably lacks `multi_file_format=zip`, without which a Claude Doc (`claude_docs`) cannot be downloaded. Add it, and expect a ZIP archive of Word files, one per text tab. They are named `NN-<tab id>.docx` in tab order, and a Doc with one text tab gives `01-document.docx`.

**A Claude Sheet fails with the same error.**
The same rule applies to a Claude Sheet (`claude_sheets`). With `multi_file_format=zip` set, the response is a ZIP archive, and inside it is one .xlsx file named `01-<id>.xlsx` that has all of the Sheet's tabs.

**The Doc's or Sheet's archive has no `files.json`.**
That is expected. Those two archives never include the index.

**An uploaded file is not in `files/_data.jsonl`.**
This file, found in the ZIP archive of a Claude Data dashboard (`claude_dashboards`) or a Claude Motion film (`claude_motion`), holds the Artifact's content as one JSON object per line. It omits uploaded files. You may find an uploaded file's address in a record, and a small image, font or sound can be held in a record, but the uploads themselves are otherwise left out.

**Some dashboard or film content seems to be missing although `whole` is not `false`.**
The `whole` field on the last line is `false` when records may be missing, as when the file is cut short. Separately, `files/_data.jsonl` always omits each person's private content, other organizations' saved results and any collection that the app doesn't export.